A command blocked while a subagent (a helper agent in the session) was working began to be raised with the user on December 16, 2026. Claude Code waited until the subagent finished and then asked about it. The behavior required a direct connection to Anthropic, and version 2.1.349 listed it as an improvement to auto mode.